**Worked routing examples in `zoom-general`**

The `zoom-general` skill in the partner-built Zoom plugin (Anthropic's knowledge-work-plugins repository) illustrates its query routing with two examples. "Create a meeting, configure webhooks, and handle OAuth token refresh" produces the chain `zoom-rest-api -> zoom-oauth -> zoom-webhooks`. "Build a custom video UI for a Zoom meeting on web" goes to a single skill, `zoom-meeting-sdk-web-component-view`. For the full TypeScript implementation and the handoff contract, the skill points to `references/routing-implementation.md`.